A museum's audio guide writer keeps an entire exhibition catalog in a prompt cache while curators ask for scripts. Now and then Claude Fable 5.1 refuses a request about a war exhibit, and the app resends it to another model. Because that second model hasn't cached the catalog, the museum pays to cache the same conversation again.

Fallback credit, a beta feature of Claude Platform, exists for this case, and it costs nothing to use. The developer sends the beta header `fallback-credit-2026-07-01` on requests that might be refused. When a refusal carries a credit token, the app retries with it within 5 minutes. Tokens that the refused request read from its cache are then billed at the second model's cache read price instead of its write price. The remaining tokens are billed at the usual model prices.